**For MCP tools, my app has to decide when each function runs and then do something with the output, right?**

No, that description is closer to resources, the Model Context Protocol (MCP) primitive that application code controls. MCP tools are model-controlled. A tool is a function, and Claude is the one that decides when to call it. The results are used directly by Claude to accomplish the task it is working on. So the decision to use a tool belongs entirely to the model, and the output serves the model too. If you want your own code to choose when data is fetched and what happens to it, you want a resource instead of a tool.